Rebuilding the binary is the most expensive operation in the test-and-fix loop of an AI code migration, so Anthropic does not let several agents start rebuilds on their own. Agents that fix failing tests only write patches. A single process collects the patches into a batch, performs one rebuild, runs the affected tests again and returns the results. Anthropic's July 2026 guide to migrations with Claude Code calls this process a build daemon and places it in step 6.